Reaching a tool and knowing how to use it well are separate needs when working with Claude. Access to outside services and data sources comes from the Model Context Protocol, or MCP. Instructions for carrying out a particular task or workflow come from skills. A user does not have to pick one, since a skill can teach Claude effective use of the tools that an MCP connection supplies.